Two TRES Finance rollup rules can claim some of the same sub-transactions when they have the same `internalAccountId`, `assetId`, `platform` and `balanceFactor`, their dates intersect, and their filters are not disjoint. The second rule may be Active, Pending or another candidate. Claude makes the user aware through a note naming that rule and its id, with up to 3 example transaction hashes, and neither drops a rule nor forces a split on that ground alone. This informational step is Check 2 (overlap) of tres-rollup-review, a skill in the TRES Finance plugin for Claude Code.